**`deny_message`: a rejection that carries guidance**

`deny_message` adds text to a denial in Claude Managed Agents. It is an optional field of the `user.tool_confirmation` event, used with `"result": "deny"`, and the agent receives its contents as the result of the rejected tool call. With that text the agent can adjust its approach, for example by opening a different file:

```json
{ "type": "user.tool_confirmation", "tool_use_id": "sevt_def456", "result": "deny", "deny_message": "Read .env.example instead" }
```